**Decision guide: inline or fullscreen for an MCP App in Claude on mobile**

An MCP App is an interactive interface that appears in a Claude conversation. Claude offers it two display modes, `inline` and `fullscreen`. The app lists the modes it can handle in `appCapabilities.availableDisplayModes` in `ui/initialize`, the host answers with the modes it supports, and the app can ask for a switch with `ui/request-display-mode`. On a phone, scrolling usually decides the choice.

**Does the content need its own vertical scrolling?** If so, request fullscreen with `ui/request-display-mode` instead of rendering inline. On mobile touch devices the conversation view owns vertical scrolling. A vertical pan that begins inside an inline app moves the conversation and never reaches the app's content, which keeps a tall widget from trapping the user.

**Is the content short enough to show whole?** Inline works in that case. The host caps the height of an inline app and clips whatever exceeds the cap, so size the app to its content height and don't depend on an internal vertical scroll container.

**Is the interaction horizontal or tap-based?** Inline also works here. Swiping a carousel, panning a map horizontally, and tapping all behave normally.

**Are both a summary and a long view useful?** Start inline and give the user an obvious way to expand, such as a fullscreen button or tap-to-expand. The inline card grows to fullscreen with a smooth transition, and closing fullscreen returns the user to the same scroll position in the conversation.